End customer eligibility, together with who holds the S3 bucket and KMS key, decides data location and Safety Case review on an Enterprise Frontier Safeguards (EFS) platform on Amazon Bedrock. A platform is a company that serves Claude to its own end customers. If the customer is eligible and the platform holds the bucket and key, the data is stored in the platform's bucket and the platform reviews. If the eligible customer holds them, the data is stored in the customer's bucket and the customer reviews. A customer who is not eligible has data in Amazon's storage, and Amazon reviews.